A Go program calling `client.Beta.Messages.New()` with the `effort-2025-11-24` header can return to `client.Messages.New()` when its new Claude model doesn't require the header. The standard call in other SDKs is `$client->messages->create()` in PHP, `client.Messages.Create()` in C# and `client.messages().create()` in Java, while `client.beta.messages.create()` turns into `client.messages.create()`. Headers such as `fine-grained-tool-streaming-2025-05-14` and `interleaved-thinking-2025-05-14` go away under the same condition. This is beta header cleanup, performed by `/claude-api migrate` in the `claude-api` Agent Skill.